Four out of five requests (80%) from Claude Haiku 4.5 went uncached when Anthropic ran its internal Claude Managed Agents task set. All of those uncached requests were short, with prompts of roughly 4,100 tokens at most. That size lines up with a per-model floor for prompt caching, the minimum cacheable prompt length, which is 4,096 tokens on Claude Haiku 4.5. On Claude Haiku 5.5 the floor drops to 512 tokens, so much shorter prompts are long enough to be cached.